**cURL: `order_by=updated_at` request for remote sessions**

`order_by=updated_at` plus `updated_at.gte` polls the Claude Compliance API for remote sessions with new activity. The call needs a Claude Enterprise Compliance Access Key with the `read:compliance_user_data` scope.

```bash
curl --fail-with-body -sS -G \
  "https://api.anthropic.com/v1/compliance/apps/sessions/remote" \
  -H "x-api-key: $ANTHROPIC_COMPLIANCE_ACCESS_KEY" \
  -H "anthropic-version: 2026-10-21" \
  --data-urlencode "order_by=updated_at" \
  --data-urlencode "updated_at.gte=2026-12-03T08:00:00Z" \
  --data-urlencode "limit=500"
```

Send the same parameters on every page until `next_page` is `null`. The list follows new activity and finishes once it reaches the present.